# Reading thinking blocks is not symmetric: Claude Fable 5.2, Claude Mythos 5.2 and Claude Opus 5.6

An application that sends Claude's thinking blocks (its reasoning from earlier turns) back in the conversation lets the model build on them. Preserved thinking decides which of those blocks the current model can use, and knowing that model A reads model B says nothing about the reverse direction.

Claude Opus 5.6 and the pair Claude Fable 5.2 and Claude Mythos 5.2 show this clearly. A conversation that moves from Fable 5.2 or Mythos 5.2 to Opus 5.6 keeps its reasoning. Moving from Opus 5.6 to Fable 5.2 or Mythos 5.2 does not.

Their overlap is large. All three read blocks from Fable 5.2, Mythos 5.2, Opus 5.5, Opus 5, Sonnet 5.5 and Haiku 5.5, and, like every Claude model, from Opus 4.8, Sonnet 5, Haiku 4.5 and earlier Opus, Sonnet and Haiku models. They differ on two groups:

| Blocks written by | Fable 5.2 and Mythos 5.2 | Opus 5.6 |
| --- | --- | --- |
| Fable 5.1, Mythos 5.1, Fable 5, Mythos 5 | Read | Not read |
| Opus 5.6, Sonnet 5.6 | Not read | Read |

The pair of models decides the outcome of a model switch, and the rules are identical on every platform. For a history with several authors, each author is checked separately against the destination. If Fable 5.1 wrote the early turns and Sonnet 5.6 the later ones, Fable 5.2 reads only the early reasoning and Opus 5.6 only the later.

A block the destination can't use never causes an error. The API drops it for that request and doesn't bill it, and Claude answers without that reasoning.